**Why the sample agent has no web access**

A developer at a logistics firm is building an agent from the examples that Claude Code supplies. She notices that the newer examples leave web tools switched off and use a particular permission setting, and she wonders whether something is broken.

This was a deliberate change. Claude Code 2.1.290 updated the Managed Agents examples in the `claude-api` skill in two ways. The examples now turn off the web tools unless the agent needs them, and they use the `auto` permission policy.

For her, an example with web tools turned off is the expected result on 2.1.290 whenever the agent has no need for them. The condition matters: the examples switch those tools off only when the agent does not need them. Seeing `auto` as the permission policy in those examples is also expected.